**Runbook: taking a capability-first Claude project from first build to final model**

**When to use it.** Follow this runbook on Claude Platform for complex tasks where intelligence matters most. Those include complex reasoning, scientific or mathematical applications, work that calls for nuanced understanding, advanced coding, high-autonomy agentic work, and applications where accuracy outweighs cost. Capability-first means starting on a highly capable model and pursuing efficiency afterward.

**Pre-flight checks.** Three models suit the approach: Claude Opus 5.6, Claude Fable 5.2, and Claude Mythos 5.2 (restricted to organizations verified through Anthropic's verification programs). Each runs with adaptive thinking always on.

- If existing code is moving to one of them, read that model's breaking changes in the migration guides first.
- If your organization has a zero data retention (ZDR) arrangement, confirm the model's data retention requirements before use.

**Procedure.**

1. Build the application on Claude Opus 5.6 (`claude-opus-5-6`).
2. Optimize the prompts with the prompting guidance for Claude Opus 5.6.
3. Evaluate whether performance meets your requirements.

**Gaining efficiency.** While refining the workflow, test a lower level of effort, the parameter that trades intelligence for speed and cost. A more efficient Claude model is the other thing to try.

**Escalating.** Move to Claude Fable 5.2 (`claude-fable-5-2`) if your evals on Claude Opus 5.6 at `xhigh` or `max` effort still fall short on demanding reasoning or long-horizon agentic work. A shortfall measured only at a lower effort level does not meet this condition, so rerun the evals at `xhigh` or `max` before switching.